A 404 on a Claude Managed Agents API path is, in the launch-your-agent skill's troubleshooting list, a reason to check the live docs for the exact resource path. The skill advises doing that before assuming the feature doesn't exist. Deployments are its example: the resource lives at `/v1/deployments`, while the docs page that covers it is named `scheduled-deployments`.